**`updateSessionRtmsAppStatus`**

`updateSessionRtmsAppStatus` is the operation ID of the Zoom Video SDK API call that updates the Realtime Media Streams (RTMS) app status for a session. It uses the PATCH method and takes the session's ID in the path as `{sessionId}`. The partner-built Zoom plugin's endpoint inventory lists it among the 21 operations of the Sessions tag.

```
PATCH /videosdk/sessions/{sessionId}/rtms_app/status
```